Every service at a regional bus-advertising agency already gets its access from AWS roles and policies. A new service will write campaign slogans with Claude, and a copywriter who codes wants to try prompts on his own machine first.

Claude Platform on AWS, run by Anthropic with authentication provided by AWS, has a method for each case. The service should sign its requests with AWS Signature Version 4 (SigV4). SigV4 is the enterprise-native path, and it integrates with existing AWS IAM policies, roles and auditing. The copywriter can use an API key instead of SigV4, the option meant for simpler integration paths: local development and scripts. He generates it in the AWS Console under **Claude Platform on AWS → API keys** and sets `ANTHROPIC_AWS_API_KEY`. His principal needs the same IAM permissions as a SigV4 caller, plus `aws-external-anthropic:CallWithBearerToken`.